An engineer on a real-estate listings tool wants to rebuild an Anthropic resource from scratch and uses `-replace`. The plan shows no errors, yet the apply stops partway, and some resources that depended on the target have already been destroyed.

The cause is `deletion_protection`, the Anthropic Terraform provider argument that blocks destroying or replacing a resource and defaults to `true`. Terraform doesn't tell the provider when it forces a replacement through `-replace`, `replace_triggered_by`, or a tainted resource. With protection on, the apply therefore fails even when the plan ran cleanly. Before it stops, the apply can destroy resources that depend on the protected one.

The safe order is to turn protection off first. The engineer sets `deletion_protection` to `false` and applies that change separately, because the provider reads the setting from state. The forced replacement comes after.